**Reusing context settings between agents**

Copying a working context-management setup from a research agent to a coding agent is unlikely to succeed, even when both rely on the same Claude API features. Different use cases get different value from one primitive depending on its parameters and prompts. Three things need tuning per agent: the guidance on what the model saves to `/memories` through the memory tool, the thresholds that govern tool-result clearing of old tool output, and the `instructions` string given to compaction, the feature that summarizes conversation history.